A `domain:` deny or ask rule in Claude Desktop on 3P places a demand on any MCP tool that fetches pages in place of Claude Desktop's own fetch. The tool's structured content has to include `destination_url`. Administrators target `WebFetch` when writing rules and hooks for this setup. Both points apply to a `managedMcpServers` entry that uses `replacesBuiltinTools`, the object that makes Claude's web fetch get every page through a tool of that server.